A pub-trivia company is porting its question-generator backend from Java to C#. An API error tells the developer that a tool option must come out of the session request, so she searches the new codebase for the old Java spelling with case matching on and gets no hits.

The spelling depends on the SDK language. In Claude Managed Agents, which is in beta under the header `managed-agents-2026-04-01`, the session field for async tools has three forms:

| Where | Field name |
| --- | --- |
| Java and PHP SDKs | `asyncTools` |
| C# and Go SDKs | `AsyncTools` |
| Everywhere else | `async_tools` |

Her Java code used `asyncTools`, and the C# port needs `AsyncTools`. Omitting that field is a fix for both `async_tools_unsupported` errors at session creation, and the session then starts without async tools.